Setting an internal help contact in a Claude Team or Enterprise organization has no effect on roles. The Primary Owner remains the same person, and nobody's role or permissions change, including those of the person or team named as the contact. What does change is the name and email that members see in Settings > Account for questions about access, seats, and managed features.